# Review of a directory submission plan

A team that runs a remote MCP server for its scheduling product drafted this plan for Anthropic's directory, the catalog of plugins and connectors inside Claude:

> We'll submit our plugin bundle only, since it already references our server. If we add a connector later, our contractor can submit it from their organization, using a second URL.

A plugin bundle is a listing for a plugin folder and its components. An MCP connector is a listing for one remote MCP server. The review found three problems.

**The connector is missing.** A remote MCP server should always be submitted as its own MCP connector, even when the bundle references it. Without that submission, the team gives up the connector's listing, which is where the details and authentication configuration are edited. It also gives up the connector's dashboard, which shows server health and usage by tool. The plugin's **Usage** tab is no substitute, because it lacks the per-tool breakdown.

**The submissions are split across organizations.** A connector and a bundle that references it can be paired when the same organization submits both. Leaving the connector to the contractor's organization misses that condition.

**The URLs differ.** The bundle's MCP server configuration should use the same URL as the connector, so that people who have both see one set of tools rather than two.

The revised plan has two submissions from the team's own organization. The server goes in first as an MCP connector. The plugin bundle follows, with skills that teach Claude how to use the server and a configuration that points at the connector's URL.